The `cold-start-interview` skill of the ip-legal plugin, in the GitHub repository anthropics/claude-for-legal, is the setup interview that writes a user's IP practice profile. It tells Claude to look for a shared company profile at `~/.claude/plugins/config/claude-for-legal/company-profile.md`. If that file exists, Claude reads it and shows a one-line confirmation covering the user's name, practice setting, company, industry and jurisdictions. The user can say "update" to change the shared profile. Once the user confirms, Claude skips the company questions and moves straight to the questions specific to the ip-legal plugin.